**The `/meetings/{meetingId}` resource**

`/meetings/{meetingId}` addresses one existing meeting in the Zoom Meetings API. It accepts `GET` to fetch the meeting, `PATCH` to update it and `DELETE` to delete it. Meeting status has its own sub-path and is updated with `PUT`. The Zoom plugin's Meetings inventory in anthropics/knowledge-work-plugins lists the operation IDs shown here.

```
GET    /meetings/{meetingId}          meeting
PATCH  /meetings/{meetingId}          meetingUpdate
DELETE /meetings/{meetingId}          meetingDelete
PUT    /meetings/{meetingId}/status   meetingStatus
```